**Editing `CLAUDE.md` and controlling auto memory in Claude Code**

Whether you want to turn auto memory on or off, look through the entries that auto memory holds, or revise a project's `CLAUDE.md` guide, Claude Code puts the task behind one command. Type `/memory` at the start of a message in your session to reach any of these three functions.